To prompt one segment of a multi-segment Seedance 2.0 reference-to-video clip, open with the first-frame framing and continue with the identity anchor `@Image1`. Next describe the scene or setting, adding the phrase "in the same exact setting" when location continuity matters, then an action line for what the subject does, the quoted speech, and lighting/format. Camera-motion verbs stay out under both the shared default framing and a cinematic progression. This ordering comes from the QuickDesign skill's `first-frame-not-camera-motion.md` in anthropics/claude-plugins-community.